An SMS concierge runs as short-lived Python functions, one per incoming text. After Claude refuses and a backup model takes over, the next text starts from the original model again.

Client-side fallback (beta) tracks the takeover in `BetaFallbackState`, which exists only in memory. Save its index with the conversation and restore it on a fresh state:

```python
saved_index = state.index  # store with the conversation

state = BetaFallbackState()  # in the next process
state.index = saved_index
```

The name varies: `index` in Python, TypeScript, PHP and Ruby, `Index` in C#, `Index()` and `SetIndex()` in Go, and `index()` in Java. The value is a position in the fallback list and not a model name, so a state used with a shorter list raises an error. Keep that in mind when a deployment removes entries while saved indexes exist.